Deploying Claude Code across a company raises practical questions about development containers, about how users authenticate, about configuring the enterprise network, and about configuring an LLM gateway. A dedicated guide exists for each of these four subjects. Administrators can reach them from the reference links on the Claude Academy page named "Set up and govern Claude Code."